A newsletter platform suggests headlines through the Claude API. Its quick screening of model, effort and thinking combinations is done, and an editor wants to keep only the three fastest.

After the quick first pass of a latency sweep, only clear losers are dropped. A configuration, one such combination, is a clear loser in two cases. It falls under the quality bar by more than the margin written down beforehand, for example the quality noise plus a few points. Or it is slower than another configuration by more than the noise, with no better quality and no lower cost. Noise is the gap between two side-by-side runs of the current setup.

A configuration that measures above the cost limit per task by more than the noise is marked "above your cost limit" and gets no full pass.